Two decisions should come before any of your work goes to an AI: the way you intend to collaborate with it, and which data you are comfortable letting it see. Settling them first leaves you with your own sharing rules. Claude Academy's AI Fluency for Scientists (beta) gives this advice in its first section, titled "Lay the groundwork."